**`anthropic_beta_claude_tag_bundle_target`: what the resource represents**

`anthropic_beta_claude_tag_bundle_target` is a resource in the Anthropic Terraform provider, which is in public beta and is installed from the source address `anthropics/anthropic`. Each instance of the resource stands for a single attachment: one Bundle, identified by an ID starting with `capp_`, attached to one Slack channel or one Slack workspace. That attachment is called a Bundle Target. The provider's documentation lists these two kinds of target and notes that more types of target can be added.